**I reran the same simple summarization prompt with Claude and the layout isn't consistent. Does that matter?**

It does if you plan to rely on the summaries. The Claude Cookbook summarization guide makes the same observation about its basic bullet-point prompt, which calls `claude-sonnet-5-5`: rerunning it gives no standard, formalized output and little structure to parse.

The guide names three costs. An unstructured summary is harder to read. It is more difficult to trust, because you cannot easily tell whether something was missed. And it is therefore trickier to use in a real-world context.

The first fix the guide tries is adjusting the prompt for more structure by adding examples of summarized documents, known as multi-shot or few-shot prompting.